A college student has written a magic 8-ball program for his handheld and is searching for the menu list where he should register it so that it shows up at startup.

On an M5Stack Cardputer-Adv running the Cardputer Buddy bundle from the cwc-makers plugin, the menu builds itself. According to the cardputer-buddy skill, the launcher `main.py` scans `/flash/apps/` at boot and lists every `.py` file it finds as a menu entry. The student places his file in `buddy/device/apps/` inside his local `build-with-claude` clone and pushes it to the device, and it appears on the next boot. Because the scan happens at boot, the new entry shows up after the device boots again. The push for a new app needs no re-flashing:

```bash
python3 onboard/scripts/install_apps.py --port <PORT> --src buddy
```

Here `<PORT>` is the port that `detect.py` last reported.